Samuel directs a small community theater and chose to have his documents delivered as pages. He assumes this now covers his marked-up venue contract, his report spreadsheet and his grant application too.

The document format preference in Anthropic's Small Business plugin deliberately leaves all three alone. The file `shared/document-format.md` gives a reason for each:

- The `contract-review` redline DOCX is a lawyer markup format that the owner explicitly asks for, not a default.
- The XLSX from `report-builder`/`report-pack` is a working data appendix, not a stylistic document choice.
- For `grant-rfp-writer`, funder portals dictate the submission format, not the owner.

The file adds that applying a personal-taste preference to a file a third party requires in a specific format "would be the wrong fix." Samuel's choice affects the skills the file does govern today, `proposal-builder` and `job-post-builder`.